A 429 `rate_limit_error` carrying the code `schema_compilation_rate_limit_exceeded` means an organization has consumed its share of compile time for JSON output schemas in Claude structured outputs, for example by sending many different schemas. It arrives before Claude runs, and schemas compiled earlier can then receive it too. The options are to retry later or send fewer different schemas. Amazon Bedrock and Claude Models on Google Cloud (Google managed) return a 529 error in this case. Some rules differ on Claude 5.5 and earlier models.